**Computer-use agent, lots of screenshots per case. How should a reviewer check what the agent saw when we hill-climb on our eval?**

Put the screenshots themselves in front of the reviewer. In the `/claude-api hillclimb` workflow, which improves a Claude-powered app against a fixed eval, any visual or structured artifact should be viewable, and a bare filename isn't enough. This covers computer-use screenshots, input images or PDFs, generated HTML, SVG or plots, and files the model wrote.

The full report viewer has prebuilt slots for artifacts and renders them in its Transcripts tab. Your eval runner only fills those slots. If you don't have the full viewer, the reviewer opens each file from the path that the eval data references.